# Questions and answers: removing older Claude Code installs

**Why did the native installer skip my PATH when I already had Claude Code?**
PATH is the set of directories a shell searches for programs. The installer leaves it unchanged when a different `claude` is still in PATH after the installer runs, so check for conflicting installations.

**Does a second copy do any harm?**
Multiple installations can cause version mismatches or unexpected behavior. Keep only one, preferably the native install.

**How do I find npm-based copies on macOS or Linux?**
Two kinds can exist. The first command below looks for a legacy local npm install, and `No such file or directory` means that location is empty. The second looks for an npm global install.

```bash
ls -la ~/.claude/local/
npm -g ls @anthropic-ai/claude-code 2>/dev/null
```

**How do I remove them?**
Run `npm uninstall -g @anthropic-ai/claude-code` for the global install and `rm -rf ~/.claude/local` for the legacy local one.

**What about Homebrew on macOS?**

```bash
brew uninstall --cask claude-code
```

Substitute `claude-code@latest` if you installed that cask.

**What about WinGet on Windows?**

```powershell
winget uninstall Anthropic.ClaudeCode
```

**Two listed paths contain `.local`. Is one an extra?**
`which -a claude` on macOS and Linux, or `where.exe claude` in Windows PowerShell, lists the `claude` binaries in PATH. An entry that ends in `.local/share/claude/bin/claude`, or `.local\share\claude\bin\claude.exe` on Windows, belongs to the native install, as does `~/.local/bin/claude` or `%USERPROFILE%\.local\bin\claude.exe`.